`minimum`, `maximum`, `multipleOf`, `minLength` and `maxLength` are `#[Constrained]` arguments that the Claude PHP SDK classes as SDK-validated. The API does not enforce them. When the SDK prepares a structured outputs request (one whose response follows a JSON schema), it does three things with each: removes it from the sent schema, appends it to the field's description, and validates the response against it.

```php
#[Constrained(minLength: 3, maxLength: 40)]
public string $title;
```

For `$title`, the length limits appear in the description text of the schema, and the check against 3 and 40 happens in the SDK.